A hierarchy with middle managers, in which a top agent hands work to team leads who each hand it on to workers, cannot be built inside one session. Work passes from the coordinator agent to a subagent and stops there. In configuration terms, any agent with its own `multiagent` field is ruled out as an entry in another coordinator's `subagents.predefined_agents` roster. List the workers directly on the coordinator instead, up to 20 entries. The rule behind this is the one-level delegation limit of multiagent sessions in Claude Managed Agents (beta).